`PPS200MI_SearchHead` and `PPS200MI_LstLine` are the Infor M3 calls through which the Claude for Manufacturing plugin reads purchase orders; Oracle NetSuite's matching record is `purchaseorder`. `PPS200MI_LstReceiptsByPO` supplies receipts, which NetSuite keeps as `itemreceipt`. `CRS620MI_SearchSupplier` and `PPS115MI_LstAltSupplier` supply supplier data, corresponding to NetSuite's `vendor` record. These five calls make up the plugin's purchasing reads in M3.